**Multi-tab functionality in Claude in Chrome**

Multi-tab functionality lets the Claude in Chrome extension manage several browser tabs at the same time. It relies on Claude's designated tab group. When a user drags tabs into that group, Claude can view and interact with every grouped tab at once. The user no longer has to move from tab to tab by hand to compile information that is spread across pages.